Claude Fable 5.2 starts from `high` effort on the Claude API when a request sets no effort value. Effort is the parameter that steers adaptive thinking, the mode in which the model decides how much to think, and that mode is always on for Claude Fable 5.2. The default is different on Claude Opus 5.6, Claude Sonnet 5.6, and Claude Haiku 5.5, each of which uses `medium`.